Two of three signature checks passed on the terminal of an engineer at a car-wash franchise. The chart and the proxy image checked out, the client image didn't, and he wonders whether that is close enough to get the loyalty-program MCP server into claude.ai tonight.

It isn't. A release for an MCP tunnel in Claude Enterprise has three signed artifacts: the Helm chart, `tunnel-gateway` (the proxy), and `tunnel-client`. Each must pass both `cosign verify` and `cosign verify-attestation --type slsaprovenance1` with cosign 3 or later. When fewer than three pass, the release must not be deployed, and the failed verification has to be fixed first.

When all three pass, he deploys by those same digests, taken from the MCP tunnel releases page. If the franchise wants to use a private registry, he copies the verified release to it.